After a timeout, a client can't tell whether its request took effect, and one Compliance API response leaves it in the same position. When a project or file in the new projects experience is being deleted, the work might be partly or completely finished even though the call failed. The remedy is to retry just as after a timeout. The response that signals this state is a 503 with no error code, meaning no value in `error.details.error_code`.